**`memory_id` and `id` in `anthropic_beta_memory`**

`memory_id` is an optional argument of the `anthropic_beta_memory` data source in the Anthropic Terraform provider, and `id` is a read-only attribute of it. Both hold the ID of the memory to retrieve, written `mem_...`. A memory is a text document at a path in a memory store. Its ID is what gets passed to retrieve, update or delete it, and the ID does not change when the memory's path does.

```hcl
data "anthropic_beta_memory" "example" {
  memory_store_id = "memstore_..."
  memory_id       = "mem_..."
}
```